Dana manages the product side of a small online furniture shop. Her team already records visitor sessions and collects analytics with OpenReplay, and she spends much of her day working in Claude. She wants to know whether she can look at those recordings and numbers from inside Claude.

The Claude Marketplace lists a plugin for this, named OpenReplay, at claude.com/marketplace/plugins/openreplay. Its listing sums up the purpose in one line: "Query and explore your replays and analytics." Replays are the recorded user sessions, and analytics are the measurements gathered about how people use the site.

To set it up, Dana opens the plugin's page in the Marketplace and chooses "Add to Claude." The plugin is then added to Claude, where she can use it to query and explore her shop's OpenReplay replays and analytics.